# Editing pass: four wrong sentences in a team README

A team running a self-hosted environment in Claude Managed Agents (one whose tools execute on the team's own infrastructure) drafted a README about its Python worker. Four sentences needed corrections.

> "To process a single job, call `run_one()` on `EnvironmentWorker`."

No such method exists. Claiming a work item is the job of `.run()` or of the mid-level poller. The single-item method is `.handle_item()`, written `.handleItem()` or `.HandleItem()` in other SDKs, and it services an item that has been claimed already. It does no polling.

> "`handle_item()` always takes its key from `ANTHROPIC_ENVIRONMENT_KEY`."

That variable comes second. When no key is passed, the method first uses the `environment_key` held by the worker, and falls back to the variable after that.

> "The session secret must be passed by hand, along with every ID."

Omitted values have fallbacks:

| Omitted value | Read from |
|---|---|
| Work item ID | `ANTHROPIC_WORK_ID` |
| Environment ID | `ANTHROPIC_ENVIRONMENT_ID` |
| Session ID | `ANTHROPIC_SESSION_ID` |
| Per-session secret | `ANTHROPIC_WORK_SECRET` |

> "Sessions on our environment need a special self-hosted parameter."

They need `environment_id=env_...`, which is what a session on a cloud environment uses too. The real differences sit outside the session: the team holds an environment key and runs a worker, either with `EnvironmentWorker.run()` from the SDK, which is the primary path, or with `ant beta:worker poll` from the CLI.